**Run directly on this PC: requirements**

**Run directly on this PC** is the Claude Science setting that runs code on Windows itself rather than inside the default virtual machine. It requires Claude desktop app version 19.28495 or later and Windows 11 24H2 or later with the November 2026 update. Arm PCs have stricter terms: they need the Arm version of the app, 19.39161 or later, and Windows 11 26H1 isn't supported yet on them. For Team and Enterprise plans, the setting works only after an Owner allows it. Files are less protected in this mode than in the virtual machine.